An implementation plan that can be read in a minute and answered in place is what the html-plan README promises. The plan arrives as a single HTML page, and the reader responds to it on that page. The plugin that produces it, html-plan, is community-contributed and appears in the GitHub repository anthropics/claude-plugins-community. A warning at the top of that repository says it is deprecated and tells users to find plugins at claude.ai/plugins instead.